**Q: So once CAISey's opening answer passes the household check, the Claude for Financial Advisors plugin trusts the rest of the thread without checking again?**

No, the check continues. The CAISey rules in Anthropic's Claude for Financial Advisors plugin say a later answer in the thread keeps the thread's household. If a later answer from CAISey, CAIS's assistant, names a household, it must be the same one. If it names another, Claude is told to return the status `IDENTITY MISMATCH` and ask nothing more. Suppose a thread opened on the Vasquez household and the answer to the follow-up named a different household: under `ask-caisey.md`, the questions stop there and the read returns `IDENTITY MISMATCH`.